A data engineer named Luis has a wrapper that resumes a paused Claude Code session with `claude -p --resume <session-id>`. He sends "never mind, summarize what you have," gets no summary, and the process fails. Rewording the message changes nothing.

The session holds a deferred tool call, one that a `PreToolUse` hook paused by returning `"defer"`, and that call's tool is now unavailable. While such a call is pending, any prompt sent doesn't reach Claude and the run exits with code 1. The `result` field starts with this text, with the tool's name filled in:

```text
<tool> isn't available, so its deferred call didn't run.
```

Luis has to settle the call first. He can make the tool available and resume again, or resume with a prompt and `CLAUDE_CODE_DROP_UNAVAILABLE_DEFERRED_TOOL` set to `1`. Before v2.1.319, Claude Code answered the prompt without the tool's result and dropped the call.